**Q: I'm preparing a rebuttal against a submission that raised a pile of issues. Surely the safest thing is for brief-section-drafter to answer every one of them?**

Not for oral advocacy. The brief-section-drafter skill, in the litigation-legal plugin of Anthropic's claude-for-legal repository, treats rebuttal, closing and argument as strategic work. It says to pick the 3-4 points that matter most, concede or ignore the weak ones, and lead with the strongest.

Its reasoning is that a tribunal remembers the first two minutes and the last two, and that "too thorough" reads as unfocused when spoken. When responding to a multi-issue submission, the skill has Claude tell you which issues it would press and which it would let go. It regards that advice as "the draft of the strategy, not just the words."